A home-renovation planner on Claude Mythos 5.1 condenses old discussion into a summary while leaving the last few exchanges word for word. The team has not enabled the `compact-2026-09-04` beta (on-demand compaction), and requests after the summary swap carry reasoning that no longer matches.

Preserved thinking binds each `thinking` block to everything sent before it, so the kept turns hold blocks whose history has been replaced. Without the beta, tail-kept compaction and background compaction have no append-only client-side form. The recommended shape is simple compaction, done synchronously.

If the team keeps its current design, two options remain:

- Send `drop_block` from the swap onward.
- Strip the thinking from the kept turns.

Either way that reasoning is gone. Dropped blocks aren't billed, but Claude Mythos 5.1 re-creates reasoning it can no longer read, which can increase output tokens. The team should measure the drops before choosing.